Twenty is the page size you get from the beta Claude Tag API for Claude Enterprise organizations when you don't specify one. Any size from 1 to 100 is accepted, while 0 or 101 returns `400` on every list. The parameter that controls this is `limit`, written `Limit` in C# and Go. Sorting can't be adjusted: results always run from newest to oldest by `created_at` (Java, PHP: `createdAt`; C#, Go: `CreatedAt`).